**Two places to learn more about frontend prompting**

A short snippet may not answer every question about getting distinctive interfaces from Claude. Once Anthropic's sample `<frontend_aesthetics>` system prompt is in place, a developer has two further resources. For a detailed written guide, Anthropic has a blog post on improving frontend design through skills. For the complete skill text, the `anthropics/claude-code` repository on GitHub holds the definition under `plugins/frontend-design/skills/frontend-design/SKILL.md`.